# Decision guide: which multiagent setup does this agent have?

A Claude Managed Agents agent (beta; send `managed-agents-2026-04-01` in the `anthropic-beta` header) reports its orchestration setup in the `multiagent` field of the object that `POST /v1/agents` returns. Work through the field in this order.

**1. Is `multiagent` null?** Then the agent is single-threaded and there is no orchestration configuration to read.

**2. Is its `type` `"coordinator"`?** Read the `agents` roster, which can mix two kinds of entry:

- An agent reference has `type: "agent"`, an `id` and an integer `version`. The coordinator may spawn that agent, at that specific version, as a session thread.
- An advisor entry has `type: "advisor"` and a `model`. The session's primary thread may consult that model in the middle of a turn.

**3. Is its `type` `"multiagent_20261001"`?** This form has three members, and each carries its own `type` of `"enabled"` or `"disabled"`:

| Member | Question it answers |
|---|---|
| `advisor` | Can the primary thread consult an advisor model mid-turn? |
| `subagents` | Can the agent spawn session threads? |
| `workflows` | Can the agent start workflow runs? |

When `advisor` is enabled, its `model` names the advisor. When it is disabled, the agent has none.

**4. Is `subagents` enabled?** Two further fields say what the threads can be. `predefined_agents` lists saved agents available for spawning, each given as `type: "agent"`, `id` and a specific `version`. `inline_agents`, itself enabled or disabled, says whether the agent may define agents on the spot, which are not saved.